# Troubleshooting: the request after a tool search in the Claude API

The first request with the tool search tool can succeed while the follow-up request goes wrong. Tool search (Claude 4.5 and later models) is a server-side tool with which Claude finds tools marked `defer_loading: true`. The entries below cover mistakes in handling what it returns.

**The follow-up request is rejected after the app answers every tool call.**
Look for a `tool_result` addressed to an ID that begins with `srvtoolu_`. That ID belongs to the `server_tool_use` block, which is Claude's call to the search tool. Anthropic's servers already ran that search, so it must never be answered. Only the `tool_use` block, which calls a discovered tool, is executed by the application and answered with a `tool_result`, the same way as in standard tool use.

**History-trimming code dropped or rewrote the search results.**
This block belongs in the message history unmodified:

```json
{
  "type": "tool_search_tool_result",
  "tool_use_id": "srvtoolu_01ABC123",
  "content": {
    "type": "tool_search_tool_search_result",
    "tool_references": [{ "type": "tool_reference", "tool_name": "get_weather" }]
  }
}
```

Its `tool_use_id` ties it to the search call, and the nested object's `tool_references` array lists the tools that were found. Exempt it from any cleanup step.

**The app swaps each `tool_reference` for a full schema.**
Remove that logic. Turning references into complete definitions is the API's job, done automatically before Claude sees them.

**The follow-up `tools` array omits deferred tools.**
The automatic expansion depends on the definitions in the `tools` parameter. Send every full definition, including the deferred ones, on each request, because the API needs them on the server for both searching and expanding.